Comparing two candidates for a patent prior-art search tool, a developer draws up a table for Claude Opus 5.6 and Claude Sonnet 5.6 and expects the pricier model to accept longer filings or know more recent events.

On those rows the two are identical. Claude Opus 5.6 and Claude Sonnet 5.6 both have a 1M-token context window, 128K max output on the synchronous Messages API, and a reliable knowledge cutoff of Oct 2026. Both use adaptive thinking that is always on, meaning the model decides how much to think, steered by the effort parameter. Effort defaults to `medium` for each on the Claude API.

Price is the row that differs. Claude Opus 5.6 costs $4 per million input tokens and $20 per million output tokens, while Claude Sonnet 5.6 costs $2 and $10, half as much on both sides.